An engineering manager notices that a throwaway script and a change to the login system wait in the same review queue, and he wants a defensible way to tell them apart. Anthropic's "The path to an AI-native SDLC" (December 17, 2026) describes how to set risk levels.

He should ask a senior engineer and the control owner to sort recent changes into three lists, giving a rationale: exploration, routine and critical. The article's examples are prototypes and throwaway scripts for exploration, small and well-tested changes for routine, and payments and authentication for critical. Ideally the decisions come from a review of industry regulations and the scope of impact, plus data on past incidents, issues, reverts and fix-forwards. The authors call the step essential because it creates a necessary constraint on which bottlenecks can be removed.